A project that avoids beta features can still steer Claude after a conversation has started. Adding a system message partway through is GA on Microsoft Foundry, Vertex AI, Amazon Bedrock, Claude Platform on AWS and the first-party Claude API, under the name mid-conversation system messages. Going further requires opting into a separate beta for each capability: changing tools, scoping a system message to a turn with `clear_at`, or setting `effort` per message. Those betas reach all five platforms, though model and API limits vary by platform.